`custom_id` is accepted as the ID key when a message batch request is written with the Claude PHP SDK, but choosing it does not change how results are read. The result entry exposes the value as the property `customID`, whichever of the two valid keys (`customID` or `custom_id`) the request used.

```php
$batch = $client->messages->batches->create(requests: [
    ['custom_id' => 'req-1', 'params' => [...]],
]);

// after processingStatus === 'ended'
foreach ($client->messages->batches->resultsStream($batch->id) as $entry) {
    echo $entry->customID, "\n";  // req-1
}
```